"Will my answers get more guarded now?" Priya, a marketing writer, asks this after her company's Owner announces a new security check on uploaded add-ons in Claude Cowork. She has started saving old drafts so that she can compare Claude's replies before and after.

She can skip the comparison. The check is skill and plugin scanning, which reviews third-party skills and plugins for malicious content when they're uploaded or edited. It runs outside her normal Claude session, so it has no effect on how Claude responds to her. What it can affect is the uploaded item: a pass installs normally, a warn result adds a caution banner to acknowledge, and a fail blocks the item unless someone with the right permission allows it.

Scanning is offered on Enterprise plans in Claude, Claude Cowork, and Enterprise plugin marketplaces, except for organizations using CMEK (customer-managed encryption keys), ZDR (zero data retention), or HIPAA configurations.